Horoscope-style daily fortunes for a novelty app have been produced by Opus 4.7 with an explicit instruction to skip reasoning. The developer tries Mythos 5.2 with the identical request and gets a 400, then lowers the effort level step by step without any change.

The field at fault is this one:

```json
{"thinking": {"type": "disabled"}}
```

Opus 4.8 and Opus 4.7 accept it. Fable 5, 5.1 and 5.2 and Mythos 5, 5.1 and 5.2 reject an explicit `thinking: {type: "disabled"}` at any effort, which is why adjusting effort made no difference.

For those Fable and Mythos models, the `thinking` parameter should be omitted from the request entirely. If the app keeps serving some traffic from Opus 4.7 or Opus 4.8, its request code can add the `disabled` setting for those two models and leave the parameter out for Fable and Mythos.